At a travel-booking startup, platform engineer Aiko routes Claude Code through the company's LLM gateway, where the model goes by an in-house alias. She asked for smaller sessions with `CLAUDE_CODE_DISABLE_1M_CONTEXT=1`, yet Claude Code warns that the 200K limit isn't enforced for her model.

Two conditions combine to produce this. Claude Code doesn't recognize the model ID, and another variable has loosened how it treats unknown IDs. Either `CLAUDE_CODE_DISABLE_UNKNOWN_MODEL_WINDOW_ENFORCEMENT=1` is set, or `CLAUDE_CODE_MAX_CONTEXT_TOKENS` has raised the assumed window past 200K. In this case the message also offers `or update to a Claude Code version that recognizes <model>`.

When the message names an ID that the installed version doesn't know, Aiko can run `claude update`. A version that recognizes the ID as a 1M-context model enforces the limit without further configuration. She can also set `CLAUDE_CODE_AUTO_COMPACT_WINDOW=200000` so that auto-compaction happens at the 200K boundary.